**Reference card: which package holds which Claude Managed Agents class in the Java SDK**

The beta Managed Agents classes used to get a first session running come from two packages. Classes that describe the agent are in `com.anthropic.models.beta.agents`, and classes that describe the session are in `com.anthropic.models.beta.sessions`.

| Class | Package suffix | Use |
|---|---|---|
| `AgentCreateParams` | `agents` | Name, model, system prompt and tools |
| `BetaManagedAgentsModel` | `agents` | Wraps the model ID |
| `BetaManagedAgentsAutoPolicy` | `agents` | The `auto` permission policy |
| Toolset and tool config params | `agents` | Tool settings |
| `SessionCreateParams` | `sessions` | Starts a session |
| `BetaManagedAgentsAgentParams` | `sessions` | Points a session at an agent |
| `BetaManagedAgentsSessionAsyncToolsEnabledParams` | `sessions` | Enables async tools |

The agent side looks like this. The model ID goes inside `BetaManagedAgentsModel.of(...)`, and the `auto` policy, which needs Java SDK 2.63.0 or later, sits in the toolset's default config. Both web tools are turned off.

```java
var agent = client.beta().agents().create(AgentCreateParams.builder()
    .name("Coding Assistant")
    .model(BetaManagedAgentsModel.of("claude-opus-5-6"))
    .system("You are a helpful coding assistant.")
    .addTool(BetaManagedAgentsAgentToolset20260401Params.builder()
        .defaultConfig(BetaManagedAgentsAgentToolsetDefaultConfigParams.builder()
            .permissionPolicy(BetaManagedAgentsAutoPolicy.builder().build())
            .build())
        .addConfig(BetaManagedAgentsWebFetchToolConfigParams.builder().enabled(false).build())
        .addConfig(BetaManagedAgentsWebSearchToolConfigParams.builder().enabled(false).build())
        .build())
    .build());
```

On the session side, async tools are enabled by one call on the `SessionCreateParams` builder:

```java
.asyncTools(BetaManagedAgentsSessionAsyncToolsEnabledParams.builder().build())
```

`BetaManagedAgentsAgentParams` is the name most likely to mislead. It mentions an agent, but it is an argument to session creation and is imported from the `sessions` package.